A script that audits rate limit overrides across a whole Claude organization first needs each workspace ID, such as `wrkspc_01JwQvzr7rXLA5AGx3HKfFUJ`, to pass to the Rate Limits API workspace endpoint. A person can look the IDs up on the Workspaces page of the Claude Console, while a script can retrieve them with List Workspaces. That endpoint leaves out the default workspace unless asked for it, so covering it requires `include_default=true`.